A board game design assistant helps a hobbyist balance card costs, and its developer wants every bit of Claude's earlier reasoning retained so that repeated requests stay cheap. The current workaround is to ask for an absurdly large number of turns and hope that no session outlasts it.

Thinking block clearing on the Claude API, part of the context editing beta, has a direct way to express this. In the `clear_thinking_20251015` edit, `keep` normally takes an object such as `{"type": "thinking_turns", "value": 3}`. To retain all thinking blocks, the whole object is replaced by the bare string `"all"`. In Python:

```python
response = client.beta.messages.create(
    model="claude-opus-5-6",
    max_tokens=16000,
    messages=[{"role": "user", "content": "Is a cost of four too low for this card?"}],
    betas=["context-management-2025-06-27"],
    context_management={
        "edits": [{"type": "clear_thinking_20251015", "keep": "all"}]
    },
)
```

This setting maximizes prompt cache hits, because kept thinking leaves the cache intact. The retained blocks continue to occupy context space.